**Q: Which close tasks can my staff start right away without waiting on anyone? We're using the close-management skill from Anthropic's finance plugin.**

Start with the Level 1 tasks in the skill's dependency map. The close-management skill, in Anthropic's knowledge-work-plugins repository, arranges month-end close tasks in five levels by what must complete before the next task can begin, and each level depends on completion of the previous one. Level 1 has no dependencies and can start immediately at T+1, the first business day after month-end. Its seven tasks are:

- Cash receipts/disbursements recording
- Bank statement retrieval
- Payroll processing/accrual
- Fixed asset depreciation run
- Prepaid amortization
- Accounts payable (AP) accrual preparation
- Intercompany transaction posting